Covering a domain together with its subdomains takes two host entries on a Claude Tag Bundle credential: a plain one for the domain and a wildcard for everything beneath it.

```json
{"allowed_hosts": ["example.com", "*.example.com"]}
```

The wildcard reaches any depth but skips the bare domain, while a plain entry matches nothing except the host it names. Broader shortcuts fail in the Claude Tag API (beta, Claude Enterprise organizations only): `*` by itself is refused in `allowed_hosts`, and so are wildcards over unrelated owners' hosts, such as `*.github.io` or `*.com`.